A spreadsheet-analysis product uploaded a new logo on Monday. By Tuesday, a prospect reports being refused when trying to connect their organization, while a large existing customer with no spending limit keeps working normally.

Both outcomes are expected for a live Linked billing app (Claude Platform OAuth beta) whose change has been sent to review. From that moment until Anthropic approves it, **Who can link** returns to **Test users only**. The Claude Console brings back the **Test users** list with the same people who were on it earlier, and the developer can add or remove names. Adding the prospect's contact lets that person link, with a cap of $50 USD or less.

Organizations that are already linked keep their cap setting as it was, whether it is above $50 USD or absent. With invoiced billing, changes to a live app aren't reviewed.